A deployment script that repeats every failed plugin upload without looking at the response may add a copy that nobody can remove individually. The safer habit is to let the failed response's status code show whether the files were already stored, and only then decide about a resend. This care is needed for both Create a plugin and Create a version because the Claude Plugins API takes no `Idempotency-Key` on any endpoint.